**Note to a new teammate: names the web tools will never accept**

You asked why your first domain list for our Claude Managed Agents agent (beta header `managed-agents-2026-04-01`) bounced. The `web_search` and `web_fetch` tools run on Anthropic's servers rather than in the sandbox, and their `allowed_domains` and `blocked_domains` lists follow one shared set of format rules. Your draft broke four of them.

First, you listed `intranet` and `wiki.internal`. Single-label names are refused, and so are `localhost` and any host ending in `.localhost`, `.local`, `.internal`, `.localdomain` or `.invalid`. Swapping in an address will not help, because IP addresses fail in every form: IPv4, IPv6, bracketed, or shorthand such as `127.1`. Moving these names to the blocklist changes nothing, since that list refuses them too.

Second, `gov.uk` was meant to cover a whole family of sites. Bare top-level domains and registry suffixes, `com` and `co.uk` among them, cannot be listed. Name each site with a full domain, in the style of `example.co.uk`.

Third, several lines were URLs. Reduce `https://example.com`, `example.com:443` and `*.example.com` to `example.com`, and do the same for `example.com/*` on a `web_fetch` entry. You can leave a lone trailing slash, as in `example.com/`, because it is ignored.

Fourth, one name had an accented letter and another had a stray space. Each entry is a registrable domain name or one of its subdomains, spelled with ASCII letters, digits, hyphens, underscores and dots. Convert an internationalized name to its `xn--` (Punycode) form, and strip whitespace and credentials. Check also that no label starts or ends with a hyphen.

Format violations like these come back as a 400 `invalid_request_error`.